A landscaping firm's developer keeps one spreadsheet titled "what Claude can't do on our AWS setup". It was filled in while building a quote-writing bot on the Messages API. The firm now wants an agent that plans seasonal jobs, and the developer intends to reuse the sheet.

The sheet describes the wrong endpoint. Claude Managed Agents, the way to run agents on Amazon Bedrock, has its own endpoint. It also has its own client, its own setup and its own permission policy defaults. The list of features missing from `bedrock-mantle`, the endpoint that serves the Messages API, does not cover it.

The agent project needs a second tab. The guide "Claude Managed Agents for Amazon Bedrock" gives the client, setup and policy defaults, and it describes what differs for Managed Agents on Bedrock, including what is unavailable. Managed Agents also has its own list of AWS regions.